The deploy script for a fitness app's coaching agent sometimes gets a wrong identifier. The developer wants the log to show the readable reason for the failure, and he has been considering an extra parsing step to pull it out of the error body.

Anthropic's `ant` CLI shapes errors the same way it shapes successful responses. Where `--transform` extracts fields from a success, `--transform-error` extracts them from an error. Retrieving a Claude Managed Agents (beta) agent with a bad ID shows it:

```sh
ant beta:agents retrieve --agent-id bogus --transform-error error.message -r
```

The path `error.message` selects the message, and `-r` prints it as a bare value. The request's method, URL and status go to stderr. From `ant` 2.17.0 the message goes to stderr as well; earlier versions print it to stdout, which matters for how the script captures it.